An orchestra's librarian-turned-developer was about to script a test client just to see Claude use her private sheet-music server. Her MCP tunnel, a Claude Platform research-preview connection between Claude and private MCP servers, is already up with the quickstart's sample behind it.

The Claude Console can make the call without any code:

1. Go to the Sessions page at `platform.claude.com/sessions` and click **Create session**.
2. In the **Agent** dropdown, pick **Create new agent**, name it, and keep the prefilled model.
3. Under **MCP servers**, click **MCP server** and select the tunnel.
4. Fill in **Subdomain** and **Path**, which are `echo` and `mcp` for the sample.
5. Select an environment, then click **Create session**.

At the environment step, a warning may say that the environment blocks MCP servers. Anthropic's instructions on using the tunnel in an agent address that case.